**Q: I want to change how often feeds get checked in regulatory-legal. I assume that's under Workflow with the other scheduling settings?**

It's under Feed configuration. The regulatory-legal plugin in Anthropic's claude-for-legal repository keeps two different cadences in two different profile sections.

Feed configuration covers regulator feeds, paid feed connectors, the cadence of the `/reg-feed-watcher` sweep and the digest channel. The sweep cadence is the setting you are after.

Workflow covers matter workspaces, the open gaps tracker, the comment deadline tracker and the digest publication cadence. That last item governs how often the digest is published, which is listed separately from how often the feeds are swept.

Run `/regulatory-legal:customize` and choose the section, or describe the change in your own words.